Effort, the parameter that governs how many tokens Claude uses when responding, is available in Managed Agents on Amazon Bedrock. It is set as `effort` on the agent's model object or in a session's model override. The supported models are Claude Fable 5.2, Claude Mythos 5.2, Claude Fable 5.1, Claude Mythos 5.1, Claude Fable 5, Claude Opus 5.6, Claude Opus 5.5, Claude Opus 5, Claude Opus 4.8, Claude Opus 4.7, Claude Opus 4.6, Claude Opus 4.5, Claude Sonnet 5.6, Claude Sonnet 5.5, Claude Sonnet 5, Claude Sonnet 4.6 and Claude Haiku 5.5.